**Q: Solo dev, Claude Code on my laptop. Do I need the same lockdown a big company would use?**

Not necessarily. Maximum security isn't needed for every Claude Code or Agent SDK deployment. A developer running Claude Code on a laptop has different requirements than a company processing customer data in a multi-tenant environment, where one deployment serves many customers. The options cover a range. At one end are Claude Code's built-in security features, such as the permissions system and sandbox mode for Bash commands. At the other end are hardened production architectures that use isolation, credential management, and network controls. Choose the point on that range that fits your situation.